**Common mistake in the Zoom plugin's state-parameter page: not verifying state**

The OAuth state-parameter page of the Zoom plugin, a partner-built Claude plugin, lists "Not Verifying State" as a common mistake. A callback that reads only `code` and exchanges it for a token, with no check of `state`, is marked wrong. The correct handler compares `state` with the session value and responds with a 403 before any exchange if they differ, which blocks Cross-Site Request Forgery (CSRF).

```javascript
// Wrong
app.get('/callback', async (req, res) => {
  const { code } = req.query;
  await exchangeCodeForToken(code);
});

// Correct
app.get('/callback', async (req, res) => {
  const { code, state } = req.query;

  if (state !== req.session.oauthState) {
    return res.status(403).send('CSRF detected');
  }

  await exchangeCodeForToken(code);
});
```